**How do I stop a Claude Cowork inbox roundup from drafting answers to things nobody expects me to answer?**

Ask Claude to sort by the action each topic needs, and tie the drafts to only one of those categories. The suggested message sweep prompt in Claude Cowork does it like this:

```
For each topic, tell me whether it needs a reply from me, needs reading, or is just FYI. Draft a reply for everything in the first bucket and keep each to three sentences or fewer.
```

Splitting "needs a reply" from "needs reading" and "FYI" means drafts appear only where you would actually have typed a response. The reading and FYI items come without drafts and stay easy to skim.